The **Instructions for Claude** section of Personal preferences, along with Cowork **Global instructions**, stays encrypted with Anthropic's key on Claude Enterprise, even where the organization has a customer-managed encryption key (CMEK). Both are set at the account level and shared across all of a user's organizations. Account data is outside the CMEK key too, including users' names, email addresses, profile pictures, and device names.